**A teammate wants to delete our handling of thinking blocks because Claude Sonnet 5.5 now runs with thinking off. Safe?**

It depends on whether the requests include tools. Claude Sonnet 5.5 (`claude-sonnet-5-5`) turns thinking off on the Messages API through `thinking={"type": "between_tools"}`, which it accepts at `high` effort or lower. That value removes the up-front thinking, meaning the reasoning before the answer or the first tool call. Progress updates, however, continue to arrive as thinking blocks, so any code path that gives Claude Sonnet 5.5 tools should keep its handling for that block type. A request that defines no tools is the simple case: with `"between_tools"`, the response holds only text, and there your teammate's cleanup does no harm.